**Plugin resource validation in command-development**

Plugin resource validation, a pattern from the plugin-dev plugin's command-development skill, has a Claude Code slash command check the plugin's own setup before running:

```markdown
---
description: Run plugin analyzer
allowed-tools: Bash(test:*)
---

Validate plugin setup:

- Script: !`test -x ${CLAUDE_PLUGIN_ROOT}/bin/analyze && echo "✓" || echo "✗"`
- Config: !`test -f ${CLAUDE_PLUGIN_ROOT}/config.json && echo "✓" || echo "✗"`

If all checks pass, run analysis.
Otherwise, report missing components.
```

`${CLAUDE_PLUGIN_ROOT}` resolves to the plugin's absolute path. One inline bash check covers the script and the other covers the config, and each echoes ✓ or ✗.